**Verification programs and a move to Claude Desktop on a cloud provider**

A verification program is the route through which an organization is granted certain Claude access, including restricted models. Approval goes to the organization, and the access is then turned on for each platform the organization uses. For an admin of a Claude Enterprise organization that is moving to Claude Desktop on a cloud provider, this has a scheduling consequence: any program or restricted model the organization relies on today should be planned as a separate step of the move, with lead time set aside for it.